`context_window[]` is spelled in the singular, unlike its neighbors `models[]` and `service_tiers[]` on `/v1/organizations/usage_report/messages`. The three filter usage by context window, by model and by service tier:

```text
models[]=claude-opus-5-6
service_tiers[]=batch
context_window[]=0-200k
```

They are query parameters of the usage endpoint in Claude Platform's Usage and Cost API. That API is legacy and supported for Claude Console organizations, and new integrations should use the beta Usage and Cost Analytics API.